An administrator on the Claude Enterprise plan cannot leave a member with no Claude model at all. Model access settings allow models to be turned off for the organization or withheld from a custom role, yet one group of models is exempt from both so that everyone retains a fallback. An Owner planning a tightly restricted role should expect its members to keep that group regardless of the configuration. The models that stay available to all members and cannot be disabled are the Haiku models.